**A finished job with a missing invoice**

A bookkeeping app categorizes invoices with many agents at once. One job ended as `completed`, yet an invoice was absent from the results, and the developer had treated that status as proof that every piece succeeded.

The job was a workflow run in Claude Managed Agents (beta), the execution of a program that an agent wrote to run other agents. When one of a run's agents fails, the server usually runs it once more on a new thread while the other agents keep working. After a second failure, the program can either handle it or let it end the run. A run whose program handled a failure can still end `completed`. The fix is an instruction: tell the agent that the session runs to report what failed, for example by listing any invoices left uncategorized.